A discharge summary on a sandbox server is stored in two forms, one as text and one as a PDF, and a research coordinator wonders which form an agent will receive. With mcp-server-fhir, the experimental FHIR connector in the anthropics/healthcare repository, the answer depends on the tool. Each stored form is called a rendition. For a document with multiple renditions, `get_document_content` picks the text rendition, and `save_document_for_extraction` picks the binary one.

The choice matches what each tool does. `get_document_content` decodes text-family types in-process and returns the text directly. `save_document_for_extraction(doc_ref_id)` writes a binary attachment to a temporary file and returns its path for the healthcare plugin's `doc-extract` skill. The coordinator gets the text version from the first tool and the PDF version, as a file for extraction, from the second.